Sofia, a DevOps engineer, runs an agent inside a disposable Linux CI container to fix lint errors. She wants no approval stops, so she chose the Claude Agent SDK's `"bypassPermissions"` permission mode, and now the agent fails at startup. Her container runs as root.

On Linux and macOS, an agent in this mode has to run as a non-root user to avoid that startup failure, so she switches the container's user. The setting itself is `permission_mode` in Python or `permissionMode` in TypeScript.

She should also know its reach. `"bypassPermissions"` runs tool calls without asking for approval, including calls to tools she never listed in `allowedTools`. Only a few calls still go to the `canUseTool` approval callback. The mode therefore belongs only in CI, containers or other isolated environments, where the agent's actions can't affect systems she cares about.